# Compatibility reference: OpenTelemetry export on Claude Platform

**What the feature does.** It traces Messages API requests and Managed Agents sessions. The Claude API can emit one span per model request and one per tool use that it runs, and application code stays unchanged. Spans flow once the organization adds a *destination*, which specifies an observability platform's OTLP endpoint and how to authenticate with it.

**Supported models**

| Family | Model IDs |
| --- | --- |
| Fable | claude-fable-5-2, claude-fable-5-1, claude-fable-5 |
| Mythos | claude-mythos-5-2, claude-mythos-5-1, claude-mythos-5, claude-mythos-preview |
| Opus | claude-opus-5-6, claude-opus-5-5, claude-opus-5, claude-opus-4-8, claude-opus-4-7, claude-opus-4-6, claude-opus-4-5-20251101 |
| Sonnet | claude-sonnet-5-6, claude-sonnet-5-5, claude-sonnet-5, claude-sonnet-4-6 |
| Haiku | claude-haiku-5-5, claude-haiku-4-5-20251001 |

**Supported platforms**

| Platform | Status | Access note |
| --- | --- | --- |
| Claude API | Stable | The admin role adds and changes destinations, and the developer role views them. |
| Claude Platform on AWS | Stable | Console sign-in goes through the AWS Console. |
| Claude Models on Google Cloud (Anthropic managed) | Stable | `roles/claude.admin` opens the Console and adds and changes destinations. `roles/claude.user` views them with the API. |

**Data handling.** Export is eligible for zero data retention (ZDR), although restrictions apply to Covered Models. Each span carries the same ZDR eligibility as the feature behind it. Organizations under HIPAA can export metadata. Delivered spans are held outside Anthropic by the service that the organization chose, subject to that service's retention and access controls.